Unwanted length in a Claude API response costs time, since each extra token has to be generated. The direct fix is to tell Claude in the prompt to be concise or less verbose. For a specific size, a request like "answer in three sentences" works better than "use at most 50 words," because language models count in tokens and not in words. Among the tips for reducing latency, this one is known as asking for shorter responses.